**Q: I heard connector names in the Claude for Government Admin Console can have capital letters now. Is it harmless to just re-capitalize our existing ones?**

Capitals are accepted, but the edit isn't always harmless. Claude for Government release 2026.11.06.1 let the Admin Console accept capital letters in connector names. Changing only a connector's capitals can reset members' tool choices for that connector and ask them to connect again, so expect those effects even though the spelling stays the same.

If you read connector events from the Compliance API, note that they include a `display_name` field with the name as typed when that name has capitals.